# How to let Claude Desktop renew a credential during a long SSH remote turn

In a Claude Desktop SSH remote session, the Claude Code engine on the host makes model requests with the credential it already holds. During a disconnect, the turn (Claude's work until it finishes responding) lasts only while the provider or gateway accepts that credential. After a refusal, it fails with an authentication error.

**1. Keep the device awake and connected.** Claude Desktop then renews an expired credential when the provider or gateway answers HTTP 401, or, on Amazon Bedrock, its expired-token 403.

**2. Meet the requirement for your setup.**

* With a credential helper, running the helper again must produce a new token, and `inferenceCredentialHelperSilentRefreshEnabled` must remain `true`.
* With an identity provider sign-in, the provider must issue a refresh token.
* With an LLM gateway, an expired token must get HTTP 401 or 403. Renewal after a 403 needs Claude Desktop 5.11492.5 or later.

**3. Confirm that Claude Desktop supplies the credential.** It passes no inference credential, and so renews none, if the host's launcher starts Claude Code or the engine uses an AWS or Google sign-in on the host.

**4. With a credential helper, make sure the pre-turn check applies.** Claude Desktop checks the token before each turn the user starts. In cases such as the following the check is skipped, and the engine uses its token until it is refused:

* `inferenceCredentialHelperTtlSec` is 120 seconds or less, so keep it above 120.
* Claude Desktop restarted, after a quit or for an update, since the engine started, so begin the long turn in a new session.
* Claude starts the turn by itself, so allow for the time from the user's last message to the end of the last such turn.